**`background service exited before it became reachable` in Claude Code**

This error tells you that the process Claude Code launched as its background service, the process that hosts background sessions, quit before it accepted any connections. Your session therefore couldn't open. The full message looks like this:

```text
Couldn't reach the background service (background service exited before it became reachable (exit code N): <the service's first error line>) — run 'claude daemon status'
```

If the service printed an error before exiting, the parenthesized reason carries the exit code or signal along with the first line of that output. That line identifies what stopped the service.